**Concurrency sets the loop's cadence**

Concurrency in the eval runner governs how quickly the `/claude-api hillclimb` loop moves, since the loop's pace depends on how soon each eval pass on the Claude-powered app finishes. The recommended level is the maximum that the rate limit permits. One condition is attached: retries have to back off with jitter, meaning randomized waits between attempts. A runner without that retry behavior does not meet the condition for maxing out concurrency.